**Can I swap my lead agent's MCP servers for a single session? And would that carry over to its subagents?**

You can, using agent configuration overrides, which are passed when you create a Claude Managed Agents (beta) session. An override can replace the MCP servers of the agent that the session runs. It also replaces those of the agent's `self` copies: the copies of itself that do work when you put `{"type": "self"}` in a `predefined_agents` list.

Subagents referenced by ID are unaffected by session overrides. A researcher listed as `{"type": "agent", "id": ...}` keeps the MCP servers from its own definition. So the answer to the second half depends on the entry type: `self` copies follow the override, and separately created agents don't.